**Can I demand a tool call from Claude Fable 5.2 for a single turn without losing my prompt cache hits?**

Yes, on platforms that offer mid-conversation system messages. These are `role: "system"` messages placed within the conversation. Append one after the most recent `user` turn and have it do three things: name the tool, state that the call is required for this turn, and tell Claude to start its response with the call. The wording could be:

```text
Calling get_shipping_quote is required for this turn. Open your response with that call.
```

You're adding to the end of the conversation and editing nothing that came before, so earlier turns keep their prompt cache hits and their thinking blocks stay valid. This replaces forced `tool_choice` (`any` or `tool`), which returns a 400 error on Claude Fable 5.2.